**I've been asked to fill in the causality part of a protocol built on the NIH/FDA template from Anthropic's clinical-trial-protocol skill. Who makes the call on whether the treatment caused an adverse event, and what categories do they use?**

In the template's example text, the clinician who examines and evaluates the participant makes that assessment for each adverse event, based on temporal relationship (the event's timing relative to the study intervention) and clinical judgment. Certainty about causality is then graded on one of two alternative scales. The two-category version uses Related and Not Related. The five-category version uses Definitely Related, Probably Related, Potentially Related, Unlikely to be related, and Not Related. This is example wording, to be customized as needed.